A documentary producer has a messy shared folder: interview transcripts with vague names, duplicates in the wrong places, and no home for research notes. He wants help tidying it but worries an assistant might throw something away. His team works in Voltn, a European file sharing and collaboration platform, and the Voltn connector for Claude covers this kind of housekeeping. Through it, Claude can create folders, upload notes that Claude has written, and rename, move and copy files. Removal is outside what it does: according to its marketplace listing, the connector never deletes files or folders. The producer can ask Claude to make a folder for research, move the transcripts into it under clearer names, and upload a note Claude writes to go with them.